**Spec review: margin comments on a data-pipeline agent proposal**

The proposal covers a multi-turn agent on the Claude API that repairs data pipelines. Quoted lines come from the draft.

> "Enable a task budget on whichever model is configured."

A task budget, the advisory token allowance that Claude sees and paces itself by, is a beta feature and isn't available on every current model. It also has a streaming requirement. Confirm support for the configured model first.

> "Pick a small round number to maximize savings."

Derive the number from data. Record per-task token spend with no budget, start at the 99th percentile, then test higher and lower values. In Anthropic's coding measurements, cost per task fell by a much larger share than pass rate, which lost a few points, but that loss grew as budgets tightened. A value under the documented floor is rejected outright, and very tight values can produce refusal-like behavior.

> "Shrink the budget after each turn."

Remove this. A mid-task change invalidates the prompt cache, so the budget is set once, on the first request.

> "Switch top-level effort when the user asks something difficult."

That invalidates the cache too. If the effort sweep shows a mixed curve, use per-message effort, which keeps the cached prefix, after checking where it is accepted. Routine turns stay low and demanding ones are raised. State what identifies a hard turn: a known task type, or a classifier whose cost and errors are counted. Validate on the eval.

> "Regenerate `system` each turn with the elapsed time."

Leave `system` untouched. Append the clock as a new message following the newest user message, using a mid-conversation system message where the model accepts one.